**Setting `GH_TOKEN` or `GITHUB_TOKEN` in a cloud environment**

`GH_TOKEN` and `GITHUB_TOKEN` can be set in the settings of a Claude Code cloud environment. A token placed there passes through to the container unchanged, so your scripts and GitHub's `gh` CLI use it directly. It is an ordinary environment variable, which means anyone who uses the environment can read it. The alternative is to leave both unset and let the GitHub proxy authenticate, which keeps the credential out of the environment configuration and the session VM.